An existing agent cannot be given MCP servers from the Create session dialog box in the Claude Console; only a new one can. That limit applies to servers reached through MCP tunnels on Claude Platform (research preview). To start a Claude Managed Agents session with such a server from this dialog box, you define a fresh agent and fill in its **Name**. Open the **Agent** dropdown menu and pick **Create new agent** to do so.